**No diagnosis header after a model switch: where to look instead**

Someone debugging a conversation routed from Claude Fable 5.1 to Claude Fable 5 may search the Claude API response for a diagnosis header and find none. That is expected, as the diagnosis header serves only the prefix check, the test for whether history before a `thinking` block was edited. Blocks dropped because the current model cannot read them are reported another way. Turn on the preserved-thinking beta header, and every such block appears with a `path` and the reason `model_binding_mismatch`:

```
{"type": "thinking_dropped", "reason": "model_binding_mismatch", "path": ...}
```